Python SDK code that collects a Claude Managed Agents session's files lists them in the `beta` namespace with an explicit `betas` argument:

```python
files = client.beta.files.list(
    scope_id=session.id,
    betas=["managed-agents-2026-04-01"],
)
```

The CLI follows the same pattern of beta namespace plus explicit header. The reason is the filter: narrowing a Files API listing to one session by `scope_id` requires that the list request itself carry the beta header `managed-agents-2026-04-01`.